**A capped first run, then no cap until something passes**

Spending in a Claude staircase cost search is predictable for the first run, which uses the top tier at low effort, its least expensive cell. If that run misses the quality floor, the search moves to higher effort on the same tier, where cost rises. Later in the walk, probes are limited to cells projected under the cost of a recorded passing cell, but no such cell exists yet. The missing reference is the incumbent, and its absence leaves the top row's rightward walk cost-unbounded before the first pass.